Every night, a wholesale distributor's backend collects the day's orders, and Nkechi wants an agent to run as one step in that pipeline. No person chats with it. Her own code must start it, give it input and collect the output, and she is unsure which Anthropic product to build on.

The Claude Agent SDK fits better than Claude Managed Agents here, because she needs programmatic control. The Claude Cookbook guide "Hosting your agent" (May 22, 2026) names four such cases: batch and job-shaped agents, internal tools, agents embedded in your own backend, and regulated environments where you have to own the infrastructure. Her job is both batch-shaped and embedded. She packages the Python agent in a container and hosts it on Docker, Modal or Kubernetes. A customer-facing chat product would point to Managed Agents first, since it supplies hosting, sessions and a UI.